# Decision guide: `callTool` or `beginCallTool` in the MCP SEP-1686 pseudocode

SEP-1686 (created 2025-10-20) is the historical record of the experimental tasks feature in the Model Context Protocol's `2025-11-25` specification. Its non-normative TypeScript pseudocode, written against the v1 SDKs, shows two ways for a host application to call a tool. A task lets the caller query a request's state and result by task ID.

**Only the result matters.** The existing form continues to work, because the proposal leaves basic request semantics alone:

```typescript
const result = await client.callTool(
  {
    name: "analyze_dataset",
    arguments: { dataset: "large_file.csv" },
  },
  CallToolResultSchema,
);
```

In the pseudocode, `callTool` is refactored so that it calls `beginCallTool` and returns `request.result()`.

**Status updates are wanted during a long call.** The new low-level method `beginCallTool(params, resultSchema, { keepAlive: 3600000 })` starts the call and returns a `PendingRequest`. Calling `await pending.result({ onTaskStatus })` on that object waits for the result and reports task status to the listener if a task was created. Host code may assume task support, since the fallback case is handled inside the SDK.

**What the choice leaves unchanged.** The tool performs the same work either way: a `tools/call` request is the same operation with or without task metadata. The task ID and `keepAlive`, the retention duration in milliseconds, affect only how the result is retrieved and retained. SEP-1686 keeps this information in `_meta` instead of dedicated request parameters, separating "what to execute" from "how to track execution".

Choosing the task route does not switch to a different execution model either. The original request still receives its response eventually, and the task adds polling as another way to obtain the result.